Writing a rollout ticket for a school-scheduling product, an engineering manager needs to list the tasks and people involved in getting full visibility into Claude usage. The main service uses the Anthropic SDK with the tool runner, and a small reporting job calls Claude through the OpenAI SDK.

Running OpenTelemetry SDK tracing and API tracing together on Claude Platform means doing both setups. The ticket needs two tasks:

1. A developer installs the Anthropic SDK and registers a tracer provider in code.
2. Someone adds a destination in the Claude Console or with the Admin API.

The combination requires the Admin permission, so a holder of that permission must be on the ticket. Coverage then extends to any client, including the OpenAI SDK, which brings in the reporting job. The combined setup is supported on the Claude API, Claude Platform on AWS, and Claude Models on Google Cloud (Anthropic managed).